Knitters upload a photo of a sweater, and a pattern app uses Claude to produce a stitch chart as an SVG file. The app's founder is sent scores for several test cases and the judge's comments, but neither the photos nor the charts.

The `/claude-api build-eval` workflow treats those files as artifacts: input PDFs and images, generated HTML, SVG or plots, and files the model wrote. They must be visible to the reviewer before grading sign-off is requested, because nobody can approve grading without having read its raw material. How the developer does it depends on the version of `report.html`. With the full viewer, filling the `attachments` slots makes the photos and charts render on the Transcripts tab. With the lite report, the developer names the artifact paths in the handover message.